If Claude asks which design system to apply to a deck or design, the organization has design systems but has not named a default. Once a default design system exists, that question goes away and Claude applies it unprompted. Whichever one is chosen, Claude does not read it from end to end for every request. The first thing it reads is the overview, followed by just the sections relevant to the job at hand. Design systems, which hold a company's colors, type and components, are a beta feature on Claude Pro, Max, Ultra, Team and Enterprise.